A museum's volunteer-built admin panel has a greyed-out "edit what this role can do" button, and the developer is hunting for the Claude endpoint to wire it to.

No such endpoint exists. In Claude Enterprise, custom roles are named sets of permissions, and the Admin API treats them as read-only. They are either defined in claude.ai organization settings or provisioned by Anthropic. The panel can display roles and the permissions each one grants, but the edit button should send administrators to claude.ai organization settings.

For the display, the custom-role read endpoints, such as `GET /v1/organizations/rbac_roles`, accept an Enterprise Admin API key with the `read:members` scope, and they work with an organization-level key. The catalog returned is the museum organization's own. These endpoints are not available to Claude Console organizations.